`source_type` is a read-only String attribute on each item of `anthropic_beta_rbac_groups`, a data source in the public beta Anthropic Terraform provider. It records how an RBAC (role-based access control) Group was created and has two available values:

- `"direct"` marks groups created directly, for example in the organization's admin settings.
- `"scim"` marks groups provisioned by the identity provider.